Two features of a news-research tool call Claude Fable 5.2. Reporters chat with it and see words arrive live, while a background job waits for whole article summaries. The developer wants declined requests retried on another model and wonders whether the two paths need separate solutions.

They don't. Server-side fallback, in beta on the Claude API, works with streaming and non-streaming requests alike. After a safety classifier refuses, the API retries on another model and returns one response. Both paths send the `server-side-fallback-2026-07-01` beta header and a `fallbacks` field, set to `"default"` or to a list of 1–3 permitted fallback models.

Two limits affect the design. The tool runner works with `fallbacks` without streaming, but a tool runner stream can fail after a fallback. Batch processing doesn't accept `fallbacks`, so the summary job loses this retry if it moves to batches.